**Q: Quotation marks keep wrapping the values I extract with the `ant` CLI. Is there one fix, or a different one for errors?**

A single flag covers both cases: `--raw-output` prints a transformed value without quotes. On successful calls, pair it with `--transform`, as in `--transform id` for bare IDs or `--transform 'content.0.text'` for message text. On Claude API errors, pair it with `--transform-error`. This lookup uses an ID that no agent has:

```bash
ant beta:agents retrieve --agent-id agent_011CZZVDfwpymJkThABEftc3 \
  --transform-error error.message --raw-output
```

```text
GET "https://api.anthropic.com/v1/agents/agent_011CZZVDfwpymJkThABEftc3": 404 Not Found
Agent not found.
```

The message `Agent not found.` appears unquoted, and the 404 request line still comes before it.